Members of a climbing gym chat with a training planner built on Claude Sonnet 5. When someone switches from bouldering to rope climbing, the developer pastes new rules into the member's own message, since she has found no cleaner place for them.

Mid-conversation system messages, which are system messages placed partway through a conversation, are the cleaner place, but Claude Sonnet 5 does not accept them. These models do:

- Claude Opus 5.6, Opus 5.5, Opus 5 and Opus 4.8
- Claude Fable 5.2, Fable 5.1 and Fable 5
- Claude Mythos 5.2, Mythos 5.1 and Mythos 5
- Claude Sonnet 5.6 and Sonnet 5.5
- Claude Haiku 5.5

Moving the planner to Claude Sonnet 5.5 or Sonnet 5.6 solves the model problem. Two related betas, mid-conversation tool changes and turn-scoped (`clear_at`) system messages, follow this same model list.